**`identity_settings_changed` and `local_execution_settings_changed` on a first version**

`identity_settings_changed` and `local_execution_settings_changed` are optional arrays on the Compliance API's `claude_desktop_deployment_configuration_updated` activity (`GET /v1/compliance/activities`). They give the paths of settings that an update to the Claude Desktop deployment configuration added, changed or removed. On the configuration's first version, each array lists every setting of its kind that the configuration states: provider, project, account, tenant and client settings in the former, local-execution settings in the latter. Values stay out of both arrays.